**Block essential telemetry and Block nonessential telemetry**

**Block essential telemetry** and **Block nonessential telemetry** are two switches on the **Telemetry & updates** page under **Organization settings > Desktop 3P** in the Enterprise Admin Console. Turning both on keeps Claude Desktop's telemetry off. They matter when migrating from a bootstrap server, because both kinds of telemetry are off by default with a bootstrap server and on with the console.